An engineering manager wants to see before-and-after evidence before her team adds design instructions to its Claude setup. Anthropic's November 12, 2025 article "Improving frontend design through Skills" showed three comparisons, each using the same prompt without and with its frontend design skill, a document of design guidance that Claude loads on demand.

The SaaS landing page started with Inter font, a purple gradient and a standard layout. With the skill, it had distinctive typography, a cohesive color scheme and layered backgrounds.

The blog layout moved from default system fonts on a flat white background to an editorial typeface with atmospheric depth and refined spacing.

The admin dashboard went from standard UI components with minimal visual hierarchy to bold typography, a cohesive dark theme and purposeful motion.

These are Anthropic's own examples and descriptions, and they give the manager three kinds of page to compare against her team's work.